**Q: Fastest way to tell whether a Zoom WebSockets setup basically works?**

Run the three quick probes from the WebSockets preflight runbook in the Zoom plugin for Claude, a partner-built plugin in anthropics/knowledge-work-plugins:

1. The access token request succeeds and returns JSON.
2. The WebSocket connects and receives at least one subscribed event.
3. The reconnect path works after a forced disconnect.

Note that the second probe asks for more than an open connection: an event from your subscription has to arrive. The third asks you to break the connection on purpose and watch the service recover. In the service logs, the runbook expects to see a connect -> receive -> reconnect sequence.